**Structured outputs don't signal that async work is over**

Structured outputs work together with async tools on the Claude Messages API, with one caution. Claude may end its turn while a call that you answered with `status: "running"` is still in progress, so the JSON you receive isn't always the final answer. There are two ways to handle it. Put a field in your schema that states whether the work has finished, or consult the running calls your application tracks before accepting the response. The API itself doesn't report which calls are running.